**An update is refused after the listing changes**

Elena, a data analyst, started updating a reporting plugin in Claude Code and left the approval prompt open over lunch. Meanwhile the maintainer pointed the listing at a new file. When she accepted, the update was refused.

The prompt concerned the plugin entry's `headersHelper` command, which produces the HTTP headers for the archive download. When Claude Code asks for acceptance (in the plugin's `/plugin` view, with `claude plugin install` or `claude plugin update`, or in the VS Code extension's **Manage plugins** dialog), it runs only the command it showed, for the archive URL it showed. If either changed in between, it refuses the install or update.

A change in the URL's query string alone doesn't count, except in the VS Code extension or with `--accept-command`, where it does. Elena can start the update again and review the current command and URL.